Marta, a freelance designer who builds small websites, can't finish the PATH setup for Claude Code. Each attempt to add `~/.local/bin` ends with a permission error on `~/.zshrc`, her shell configuration file. She has run `ls -l ~/.zshrc`, and the third field, the owner, reads `root`.

The repair depends on that owner. When another user such as `root` owns the file, she takes ownership, which needs administrator rights:

```bash
sudo chown $(whoami) ~/.zshrc
```

Had the listing shown her own username, the file would simply be read-only, and she would make it writable:

```bash
chmod u+w ~/.zshrc
```

If the error names a different file, such as `.bashrc`, that file replaces `~/.zshrc`. Fixing the permission doesn't change the PATH by itself, so after either command Marta runs the two PATH commands for her shell once more.